**Q: I like to have my information ready before I start anything. What will the privacy-legal plugin ask me when I open a new matter?**

Running `/privacy-legal:matter-workspace new <slug>`, from Anthropic's claude-for-legal repository, starts an intake interview with seven items. It asks for the client (the party represented, or the internal business unit if in-house), the counterparty (there may be several), the matter type and the confidentiality level. Next come the key facts, in 2–5 sentences on what the matter is about, who the stakeholders are and what's at stake. It then collects matter-specific overrides to the practice playbook, such as a different liability cap ("client requires 24-month LoL cap not 12") or a relationship-preserving tone. The last item is the slugs, or short identifiers, of any related matters.